A museum's small IT team runs an agent that helps draft exhibit notes. Tomasz wants to switch off one tool while leaving the setting that covers the whole toolset untouched.

In the Anthropic Terraform provider, the agent is an `anthropic_beta_agent` resource. Its `agent_toolset_20260401` toolset has a `default_config`, the default configuration applied to all tools in the set, and a `configs` list of per-tool overrides. An entry such as `glob`, `grep`, `read` or `web_fetch` takes an optional Boolean, `enabled`, which sets whether that tool is enabled and available to Claude. Because the per-tool `enabled` overrides the `default_config` setting, Tomasz only has to add one entry:

```terraform
tools = [{
  agent_toolset_20260401 = {
    configs = [{ web_fetch = { enabled = false } }]
  }
}]
```

With that entry, `web_fetch` is unavailable to Claude in this agent whatever `default_config` says.